**Can I change the tools partway through a conversation with Claude Mythos 5.2 on Amazon Bedrock? Also curious about fallback credit.**

Neither is something to rely on with that combination. Anthropic's docs don't list Claude Mythos 5.2 on Amazon Bedrock for mid-conversation tool changes, and they don't list it for fallback credit either. Claude Fable 5.2 on Bedrock is absent for both features too.

Keep in mind that Bedrock offers these two models only on the `bedrock-runtime` endpoint, so broad statements about Bedrock support don't settle what they can do. If your design needs the tool set to change mid-conversation, or assumes fallback credit, treat that as undocumented for these models on Bedrock and plan without it.